**Finding out what breaks without touching any code**

A developer planning a switch to Claude Opus 5.6 may want to see the problems first and decide on fixes afterward. Claude can do that check and make no changes, provided the request says so. The wording that does this asks for a list, gives the model ID, and ends with an instruction against editing:

```text
/claude-api list what breaks moving to claude-opus-5-6. Don’t edit code.
```